**Dashboard mistakes to avoid, per the metrics-review skill in Anthropic's product-management plugin?**

The skill names six dashboard anti-patterns:

1. **Vanity metrics**, which always go up but do not indicate health.
2. **Too many metrics**, where the dashboard needs scrolling to see.
3. **No comparison**, meaning raw numbers without a previous period or target.
4. **Stale dashboards**, whose metrics have not been updated or reviewed in months.
5. **Output dashboards**, which measure team activity instead of user and business outcomes.
6. **One dashboard for all audiences**, when executives, PMs and engineers need different views.